**A teammate's Claude Code says `Not loaded: custom /ship, /steward`, but mine shows different text for the same clash. Why, and what should she do?**

Her Claude Code is likely older than v2.1.346. Before that version, a custom skill or command whose name clashed with the built-in `/ship` or `/steward` command produced one of three messages: `Not loaded: your /ship`, `Not loaded: a custom /ship`, or `Not loaded: custom /ship, /steward`. All three point to a custom skill or command using a name that the built-in commands reserve, such as `ship`, `ship-local`, or `steward`. The fix for these messages has two parts: she should rename the custom skill or command, then restart Claude Code.